**Q: The ops container in openshell-policy works well on my laptop. Is it fine to deploy it to production as is?**

No. The ops container of the openshell-policy quickstart, in Anthropic's claude-quickstarts repository, is meant for a laptop and not for production. It runs as root, and the setting `protect_signers: true` refuses that. The container exists to solve a Docker Desktop problem: the NVIDIA OpenShell gateway sits on the Linux VM's network, which nothing on the Mac can reach, so the OpenShell CLI, the prover, `ant` and agentpolicy run beside it through `scripts/ops`. On Linux the host shares the gateway's network, and the ops container is optional if the OpenShell CLI and prover are installed on the host.